To learn which scope a key is missing after the Compliance API refuses a request, read the error message, which lists what the key has next to what is required. Here a key with `read:compliance_activities` made a request that calls for one of two other scopes:

```json
{
  "error": {
    "type": "permission_error",
    "message": "Missing required scopes. Got: ['read:compliance_activities'] Needed one of: ['read:compliance_user_data', 'read:org_audit']"
  }
}
```

The type reported for a missing scope is `permission_error`.